**Review comments on a chart-reading script (Claude API vision, TypeScript)**

A teammate wants Claude Opus 5.6 to explain a chart saved as `chart.png`. The submitted draft builds its user message like this:

```typescript
const bytes = fs.readFileSync("chart.png");

const content = [
  { type: "image", source: { type: "base64", data: bytes } },
];
```

**Comment 1: encode the file.** The `data` field holds a base64 string, and this draft passes raw bytes. Append `.toString("base64")` to the `fs.readFileSync` call.

**Comment 2: complete the source.** A base64 source is made of three fields: `type: "base64"`, `media_type` and `data`. Add `media_type: "image/png"` for this PNG. The shorter two-field shape, `type: "url"` plus `url`, belongs to images referenced by web address.

**Comment 3: ask the question.** In a vision request the `content` array of the user message pairs the image block with a `{ type: "text", text: "..." }` block that says what Claude should do with the picture.

**Comment 4: keep the bare path.** If this file is an ES module, `__dirname` is undefined and using it throws a `ReferenceError`. The plain relative path resolves against the working directory and can stay.

The revised version, using `@anthropic-ai/sdk`:

```typescript
import fs from "fs";
import Anthropic from "@anthropic-ai/sdk";

const client = new Anthropic();
const imageData = fs.readFileSync("chart.png").toString("base64");

const response = await client.messages.create({
  model: "claude-opus-5-6",
  max_tokens: 16000,
  messages: [
    {
      role: "user",
      content: [
        {
          type: "image",
          source: { type: "base64", media_type: "image/png", data: imageData },
        },
        { type: "text", text: "What trend does this chart show?" },
      ],
    },
  ],
});
```

Should the charts later be published online, only the `source` object changes. The call to `client.messages.create` and the text block stay as written.